**Page one works, page two never does**

Two helpers build requests in a podcast studio's transcript reader. The first honors the sort direction that the producer picked. The second, used for every later page, hard-codes the opposite direction. Producers see the opening screen and then this 400 `invalid_request_error`:

```text
The page parameter is not a valid cursor for this request.
```

The token itself arrived intact. On the Claude Compliance API endpoint `GET /v1/compliance/apps/sessions/local/{session_id}/messages`, which serves local sessions (sessions run on users' machines), each `page` cursor is bound to the session and the `order` it was issued for. Using it with another sort order or another `session_id` is refused.

Have both helpers share one `session_id` and one `order` for the whole pass through the pages, changing only `page` to the latest `next_page`. A different order or session needs its own pass, started without `page`.